**Q: Nobody is at the keyboard in CI. What happens when a Claude Security scan reaches a point where it would normally ask me something?**

It doesn't ask. The ci-review skill, which is the scan run by the Claude Security plugin's GitHub Action, instructs Claude to ask no questions at any point. Two rules fill the gap. First, invoking the skill counts as the user's "Yes" to the scan's fixed start confirmation, so that step of the scan recipe is already answered. Second, wherever one of the plugin's recipes (the job instructions that the skill follows) would put a question to the user, Claude takes that question's "I don't know" default and says what it chose.